Enterprise Frontier Safeguards (EFS), with which companies building on Claude can offer eligible customers zero data retention, was in beta on four platforms when Anthropic announced it on December 17, 2026. Those were the Claude Platform, Claude Platform on AWS, Amazon Bedrock, and Claude on Google Cloud. Microsoft Foundry was not among them on that date; Anthropic said support for it was "coming soon."